# How to deploy the Meeting Prep Agent as a Claude Managed Agent

The Meeting Prep Agent, whose slug is `meeting-prep-agent`, builds a briefing pack ahead of every client meeting. Anthropic publishes it in the GitHub repository anthropics/financial-services in two forms that share one source: a Cowork plugin with the same name, and a Managed Agent cookbook for `POST /v1/agents`. These steps cover the cookbook, which lives in `managed-agent-cookbooks/meeting-prep-agent`.

**1. Work from the template's directory.** The deploy command reaches the script by a relative path, two levels up from `managed-agent-cookbooks/meeting-prep-agent`.

**2. Export three environment variables and run the script.** The variables are `ANTHROPIC_API_KEY`, `CRM_MCP_URL` and `CAPIQ_MCP_URL`. The script takes the agent's slug as its argument.

```bash
export ANTHROPIC_API_KEY=sk-ant-...
export CRM_MCP_URL=... CAPIQ_MCP_URL=...
../../scripts/deploy-managed-agent.sh meeting-prep-agent
```

According to the repository's overview of its cookbooks, `deploy-managed-agent.sh` uploads skills, creates the leaf workers and calls `POST /v1/agents` with the resolved config.

**3. Connect the trigger.** A platform team deploys the template behind the firm's own workflow engine, and for this agent that engine typically starts a run from a calendar event. Sample steering events, the instructions sent to direct the deployed agent, are in the template's `steering-examples.json` file.

**4. Route the result to the advisor.** The template's README carries a warning headed "Not guaranteed": the pack is meant for the advisor and not for the client. It adds, "No client-facing send."